**Without any templates to upload, what hiring and termination questions should I be ready for in the employment-legal setup?**

The cold-start interview of the employment-legal plugin, in Anthropic's claude-for-legal repository, walks through both topics when you share no templates. On hiring, it asks when legal sees an offer: every offer, only exec offers, only those with restrictive covenants, or never. It also asks what the standard offer letter contains. On termination, it asks when legal gets involved: every termination, performance cases only, or RIFs (reductions in force) only. Two severance questions follow. One is whether standard severance is set by formula, discretionary, or not offered. The other is whether a release is always required or only above a certain severance amount.